**Q: I found a handy flow in the Zoom plugin's examples folder. Can I treat the paths in those examples as the official ones when I build against Video Management?**

No. The Zoom plugin for Claude, in Anthropic's knowledge-work-plugins repository, separates the two roles. Its rest-api skill's `../examples/` directory is meant for orchestration patterns, and the plugin says explicitly not to use it as the canonical source of path names.

For paths, use `references/video-management.md`. That file is intended for endpoint discovery and inventory, and its methods and paths are generated from the `paths` object of the official Zoom API Hub OpenAPI document. A sensible workflow is to borrow the overall pattern from an example and confirm every method and path against the reference file.